The day after a tidy-up of old project assets, an IT administrator at an architecture firm notices that the nightly drawing-index agent did not start. She suspects that something it depends on was shelved. In Claude Managed Agents (beta), a failed deployment run carries an `error` object with a `type` and a human-readable `message`, and `GET /v1/deployment_runs?has_error=true` lists those runs.

Six error types point to an archived or disabled dependency:

- `environment_archived_error`: the deployment's environment was archived.
- `agent_archived_error`: the deployment's agent was archived.
- `vault_archived_error`: a vault referenced by the deployment is archived.
- `memory_store_archived_error`: a referenced memory store is archived.
- `workspace_archived_error`: the deployment's workspace was archived.
- `organization_disabled_error`: the deployment's organization is disabled.

Her run shows `memory_store_archived_error`, so she knows which kind of asset to look at and reads `message` for the description.